**Q: Code samples and guides show me results, but they don't teach me in any particular order. Does Anthropic have actual lessons on building with Claude?**

Yes. Anthropic's Courses, at https://academy.claude.com/courses, are step-by-step lessons on building with Claude. They are listed among the Claude Platform learning resources, next to the code-oriented and guide-oriented material: the Claude Cookbook (replicable code samples and implementations), the Quickstarts (deployable applications built with the Claude API) and the use case guides (in-depth production guides). Of these, Courses is the one in lesson form, so start there when you want to be taken through the material one step at a time. The address is on academy.claude.com, a different host from platform.claude.com.